Translators at a video-game studio send Claude a large, fixed glossary plus a different line of dialogue on every call. The engineer behind the tool wants to choose exactly which piece is stored for reuse, namely the glossary, instead of leaving it to whichever block comes last.

That calls for manual cache control in the Claude API's prompt caching. The top-level `cache_control` parameter automatically caches the last cacheable block and is the recommended default. For fine-grained control, leave it out and add `"cache_control": {"type": "ephemeral"}` to the specific content blocks instead. With the Python SDK:

```python
import anthropic

client = anthropic.Anthropic()
response = client.messages.create(
    model="claude-opus-5-6",
    max_tokens=16000,
    system=[{
        "type": "text",
        "text": glossary,
        "cache_control": {"type": "ephemeral"}
    }],
    messages=[{"role": "user", "content": dialogue_line}]
)
```

The marked glossary has to stay unchanged, since caching is a prefix match and any altered byte invalidates what follows it.